Setting up an organization's own key and then immediately attesting to a security control in claude.ai does not guarantee that the written answer is encrypted with that key. The key might take effect later than setup, and any comment saved in the meantime remains under Anthropic's key. Once the key is in effect, newly saved comments are encrypted with it, while the attestation's fields (the control, value, time and account, among others) are stored without it. This is how customer-managed encryption keys (CMEK) apply to Security posture attestations.